**Q: Incident and on-call tools in the Grafana Cloud plugin for Claude?**

Five tools on the Grafana Cloud plugin's Claude marketplace listing are named for this kind of work. Three have "incident" in the name: `create_incident`, `get_incident`, and `add_activity_to_incident`. The other two are named for on-call information: `get_current_oncall_users` and `get_oncall_shift`. The plugin connects Claude to a Grafana Cloud stack, and investigating incidents is one of the uses that its listing states, together with querying metrics, logs, traces, and profiles and acting on dashboards and alerts.